**Access Transparency got enabled for our workspace this morning. Does it apply right away, and does it reach back to messages Anthropic already retains?**

Coverage begins at enablement, whether for an organization or a workspace, though up to 2 hours can pass before your content is actually covered. Access Transparency is what writes `anthropic_access` events to the Compliance API Activity Feed when Anthropic personnel view covered content.

Older content is less certain. Messages still inside your retention window when the feature was turned on might produce events if someone accesses them, but Anthropic gives no guarantee for anything written earlier. Use the enablement date as the point where reliable coverage starts.